# Choosing a DataHub Skills Skill by Request

Four skills in DataHub Skills, a Claude marketplace plugin, answer different kinds of request about a DataHub instance. This guide sorts them by what the user is asking for, following the plugin's own descriptions.

**If the request is to change what DataHub records about data,** the match is datahub-enrich. It adds or updates metadata, and the kinds it handles include descriptions, tags, glossary terms, ownership, deprecation, domains, data products, structured properties and documents.

**If the request is about where data comes from or goes,** datahub-lineage applies. It is meant for exploring lineage, tracing data dependencies, performing impact analysis, finding root causes, mapping data pipelines and understanding how data flows between systems.

**If the request mentions evals,** it belongs to datahub-evals, which runs the evals saved in DataHub and reports the answers for judging. Phrases that trigger it include:

- "run our evals"
- "run the eval suite"
- "run eval urn:li:eval:..."
- "how are our evals doing"

**If the request concerns showing an app inside DataHub,** choose datahub-mfe-configure-app. MFE stands for Micro Frontend, and this skill configures a DataHub instance to load and display such an app. Registering an MFE with DataHub, adding one to the nav sidebar and setting up MFE config for local development are all cases for it.